**Q: What does BrainLogic's CTO think assistants like Zapia could mean for people living far from big cities?**

Nicolás Loeff, CTO of BrainLogic, the startup behind the Claude-based assistant Zapia, predicted that AI will help people in remote regions who lack access to most services but have a cell phone connection. In Anthropic's case study he said, "They can talk to a personal AI assistant about their problems and get responses in their own dialect and cultural context." Loeff also made a broader claim: "AI has the potential to democratize high-quality services across Latin America, regardless of location or economic status." Both statements are his outlook for the future.